Wei, a technical writer, wrote a small script that prints "Remember the house style guide." He wired it to run after Claude Code's tool calls, and it finishes cleanly, yet Claude never seems to see the sentence.

The cause is how Claude Code treats a hook's output. A hook is code that runs at a fixed point in the agentic loop, and exit code 0 means success. If standard out is JSON, Claude parses it. Plain text, on the other hand, is ignored on most events, including the PostToolUse event Wei chose.

Three events are the exception. On SessionStart, UserPromptSubmit and UserPromptExpansion, plain text on standard out is added to context. Wei registers the same script under SessionStart, keeps the exit code at 0, and the reminder now enters the conversation when a session begins.